A claimed gain of 9 points dropped to 3 points after re-grading in one measured eval, which shows how much a result can depend on the scoring step. The lesson applies when a developer tuning a Claude app sees the same case fail round after round. Adding more prompt text aimed at that case should wait until the scoring itself has been examined. Persistent failures are believed only after an audit of the grader.